# Questions about the tenant Billing page in Claude for Government

**Who is the page for?**
The **Billing** page in the tenant admin area serves tenant administrators who monitor billing-account balances and set spend caps on organizations.

**Why is there no Billing tab in my navigation?**
Claude for Government shows the tab only when credits apply to your tenant. A tenant to which credits do not apply will not see it.

**What can I see and do there?**
Each billing account is shown with its **available balance**, plus any credit that expired unspent since the last time credit was added. You also set per-organization spend caps here, which limit how much any one organization can draw from its account.

**What is a billing account?**
It is a funding pool holding a dollar balance of credit. Anthropic sets it up for your tenant.

**Where does the credit come from?**
Anthropic adds credit to the account as part of your agency's procurement.

**Who is told when the balance gets low?**
Alerts go out by email. An organization's owners receive them. If an organization has no owners, the alerts are sent to tenant administrators instead. For example, when one organization has two owners and another has none, the two owners are emailed for the first, and tenant administrators are emailed for the second.